**Is there a separate beta build of the Anthropic Java SDK?**

*I'd like to try a Claude API feature that's marked beta, and I expected to hunt for a preview client. What do I actually need?*

Most beta features are reachable from the client that you already have. A beta feature of the Claude API is one offered ahead of general release so that new functionality can be tested and early feedback collected. In the Anthropic Java SDK there are two parts to using one. First, go through the client's `beta()` method, as in `client.beta().messages()`. Second, enable the specific feature by adding its beta header with `.addBeta()` while you build the message parameters. `beta()` covers most beta API features rather than all of them. The Features overview shows the availability of each capability and tool.